**Generated types over hand-written copies in the Anthropic Python SDK**

The CLAUDE.md contributor guide of anthropics/anthropic-sdk-python prefers generated types to hand-written copies, and gives two practices. Lists are derived from generated types and pinned with a tripwire test, as `test_binary_media_types_track_generated_api_types` does. Helpers return the concrete generated param type, so that a spec change becomes a type error:

```python
to_dict() -> BetaToolParam
```

The guide also asks contributors to mark discriminated unions with `UnionDiscriminator`, which is what the generated models do.